`"type": "http"` in an MCP Inspector catalog entry is an accepted alias of `"streamable-http"`. The catalog is the Inspector's writable server list, and when the Inspector writes it back it uses the long form. That write also omits every field whose value equals its default, which keeps diffs minimal. The entry below would be saved with `"type": "streamable-http"` and without `protocolEra`, since `legacy` is that field's default.

```json
{
  "type": "http",
  "url": "https://api.example.com/mcp",
  "protocolEra": "legacy"
}
```